# Using the `ant` CLI with Claude Models on Google Cloud

The Claude Platform's official CLI, `ant`, lets a user send messages, upload files, manage agents and sessions, and script any Claude API endpoint from a terminal. It can also route requests to Claude Models on Google Cloud (Anthropic managed). Setup consists of a Google sign-in and a named workspace:

```sh
gcloud auth application-default login

export ANTHROPIC_GOOGLE_CLOUD_PROJECT=my-project
export ANTHROPIC_GOOGLE_CLOUD_WORKSPACE_ID=wrkspc_...
ant models list
```

From then on, requests travel through the Google Cloud gateway, and `ant` keeps the Google access token fresh by itself.

Flags offer the same settings: `--google-cloud-project`, `--google-cloud-workspace-id` and `--google-cloud-location`. The location defaults to `global`, and the project defaults to the one attached to the Google credentials. Those credentials come from Application Default Credentials, Google's lookup mechanism, and `ant` uses whatever it finds. A service account key named by `GOOGLE_APPLICATION_CREDENTIALS` therefore works as well as a `gcloud` login.

Google credentials are sent to the gateway and nowhere else. For that reason the general `--base-url` flag and `ANTHROPIC_BASE_URL` variable are not used in this mode. Changing the gateway URL requires `--google-cloud-base-url` or its variable, `ANTHROPIC_GOOGLE_CLOUD_BASE_URL`.

One command is unavailable: `ant beta:worker` is not supported on Google Cloud. The same restriction holds on Claude Platform on AWS and on Microsoft Foundry.